After an application has read a file or listed a directory on Claude's behalf, the output still has to get back to the model. The way to send it is to extend the existing Messages API conversation by one message. That message has the `user` role, even though the application's code produced its contents. For the text editor tool's `view` command, the output travels inside this message in a `tool_result` content block.